`ant models list` is the `ant` CLI command that renews an `ant auth login` sign-in. It matters for the `anthropic` Ruby gem, which through at least version 2.22.0 does not renew sign-ins and fails with a 401 once the `expires` time has passed. The sign-in remains good in that state, so moving to an API key is unnecessary. Should the renewal command fail, sign in again.

```bash
ant models list

# Only if the command above fails
ant auth login
```